**Q: Picked Kyoto from the comparison Claude made. Can it plan the actual days too?**

Yes. Once you've chosen a destination, the Claude app can research and build a day-by-day itinerary in the same conversation. Spell out what you want included: sights, neighborhoods, restaurants, day trips, approximate costs and booking information are all things you can ask for. For a week in Kyoto:

> I've decided on Kyoto! Can you create a 7-day itinerary with specific recommendations for temples to visit, neighborhoods to explore, restaurants for each meal, and day-trip options? Include approximate costs and booking information.

Change the trip length and the types of sights to fit your plans.